**Is there any platform where Claude Managed Agents has left beta? I heard the Claude API version was further along than the cloud ones.**

No platform differs in status. Claude Managed Agents is supported on four platforms, and it is in beta on each of them:

- Claude API: beta
- Amazon Bedrock: beta
- Claude Platform on AWS: beta
- Claude Models on Google Cloud (Anthropic managed): beta

The beta header for the product is `managed-agents-2026-04-01`. If you are migrating an existing agent on Amazon Bedrock, be aware that parts of the general migration guidance do not apply as written there, so read the Claude Managed Agents for Amazon Bedrock guide first.